`room:read:master` and `room:write:master` make up the Rooms Web category of Zoom classic OAuth scopes in the Zoom plugin's oauth skill (anthropics/knowledge-work-plugins). The first views a sub account's Zoom Rooms information and has only one associated API, List Digital Signage library playlist published rooms. The second manages a sub account's Zoom Rooms information through four APIs: Update Digital Signage library playlist published rooms, Add a digital signage image or video, Update a Digital Signage image or video file, and Delete a Digital Signage content item.